`safeguards-data/slab/` is an example of a path that some IAM roles can act on in Enterprise Frontier Safeguards (beta) customer-owned storage on Amazon S3. For `ingest`, `read`, `maintenance`, `media-erasure`, and `verify`, the permissions that a role has on a prefix also apply to the same prefix under `safeguards-data/`. Those nested prefixes fall under the bucket's lifecycle rules and its bucket policy as well.